**How to recover when a Managed Agents stream drops mid-preview**

This procedure applies to Claude Managed Agents (beta) clients that opted in to event deltas, the `event_start` and `event_delta` events that preview an agent's text before the buffered `agent.message` arrives. Suppose half a paragraph is on screen and the connection closes.

1. **Give up on the missing deltas.** They go only to the connection that asked for them, and only for as long as it stays open. Nothing is replayed on reconnect, and no request exists to fetch them again. The rule is identical for the session-level stream and for every session thread stream.

2. **Reopen the stream.** Pass `event_deltas[]` again if you want later messages previewed, because the opt-in belongs to each connection. In a shell, percent-encode the brackets or quote the URL:

```
GET /v1/sessions/{session_id}/events/stream?event_deltas%5B%5D=agent.message
```

3. **Expect silence for the message already in progress.** A connection that opens after a model request began gets no deltas for that in-flight event, so the half paragraph will not resume growing.

4. **List the event history.**

```
GET /v1/sessions/{session_id}/events
```

The history holds whatever buffered events were emitted during the gap. If the `agent.message` that your preview was waiting on went out while you were offline, it is there. The preview events themselves are absent, since `event_start` and `event_delta` are never persisted in session or thread history.

5. **Swap the preview for the record.** Find the `agent.message` whose `id` matches the one announced in `event_start`, and render its content in place of the partial text.